`javascript_exec` comes with a network precondition. This member of the browser toolset (beta in Anthropic's Python and TypeScript SDKs) lets Claude run script in a page, and a script can transmit the page's content to any address the browser can reach. Leave it at its default, disabled, unless egress rules are in place. Egress rules are limits on outbound connections, and they should allow only the hosts that the task needs.